Safety correspondence and monitoring metadata are what reach Anthropic; inputs, outputs, and excerpts never do. The safety data itself sits in a cloud account belonging to the company that built a product on Claude or to its customer, where automated safety systems write it and read it back for monitoring. Review of the flagged risks, called Safety Cases, belongs to the owner of that storage. This data flow describes the architecture of Enterprise Frontier Safeguards zero data retention (EFS ZDR).